`hooks/hooks.json` in a Claude Code plugin contains one top-level `hooks` object. In this example, a `PostToolUse` hook with the matcher `Write|Edit` runs a linter on every file that Claude writes or edits:

```json
{
  "hooks": {
    "PostToolUse": [
      {
        "matcher": "Write|Edit",
        "hooks": [{ "type": "command", "command": "f=$(jq -r '.tool_input.file_path') && npm run lint:fix -- \"$f\"" }]
      }
    ]
  }
}
```

The command extracts `.tool_input.file_path` with `jq` and hands that path to `npm run lint:fix`. When migrating an existing setup, substitute your own `hooks` object for this one.